**`system_prompt` and `tool_specs` in desk_agent**

`system_prompt` and `tool_specs` are functions of `desk_agent`, the auto-claims eval behind the Claude Cookbooks latency cookbook.

```python
system_prompt(*, no_commentary=False)
tool_specs(*, big_pages=False)
```

The first returns the system prompt, with `NO_COMMENTARY` appended when asked. The second returns five lookups and three recorders, ready to pass as `tools`. A recorder is the tool the assistant calls to finish a task. `RECORDERS` maps a task's type to its recorder, and `is_terminal(name)` is true for the recorders.